**A weeks-long lab notebook chat with a rejected server name**

Researchers keep one long conversation per experiment in a lab notebook app, which reaches a sample database named `samples:9000` through the MCP connector. Claude Sonnet 5.6 rejects the colon with a 400 error, and nobody wants to restart those chats.

Rename the server, say to `samples-db`, in both `mcp_servers` and `tools`. In running conversations, also change `server_name` on every `mcp_tool_use` block sent back. This edits earlier turns, which returns errors by default on Claude Sonnet 5.6. Until each conversation ends, send the `thinking-binding-controls-2026-08-01` beta header with this setting:

```json
"thinking": {
  "type": "adaptive",
  "block_binding": { "prefix_mismatch_behavior": "drop_block" }
}
```

The API drops the failing thinking blocks and lists them in the response's top-level `input_transformations` array. Use `"drop_block"` only as a stopgap, since dropping blocks can raise output tokens.